**System prompt is clean. Done?**

*I've audited our main prompt for the Claude model we run now. Anything else to check in an agent project?*

Two more places: tool descriptions and skills. The stale patterns that show up in prompts tend to appear there too, so both deserve an audit against your current Claude model.

Search them for the same things you removed from the prompt. One group is over-specific instruction written for an older model, such as "verify twice," "be maximally thorough," or a mandatory step-by-step procedure. The other is text that no longer fits, such as contradictory rules or a hand-rolled reasoning scratchpad.